Claude Code Action can update documentation automatically when particular files change. The workflow triggers on `pull_request` with a `paths:` filter and passes a `prompt` describing the update. When a PR modifies matching files, the action sees the `prompt` and runs in agent mode, and Claude updates the README with the latest endpoint documentation and pushes the changes back to the PR. The action's documentation refers readers to `examples/pr-review-filtered-paths.yml`.

```yaml
on:
  pull_request:
    paths:
      - "src/api/**/*.ts"

steps:
  - uses: anthropics/claude-code-action@v1
    with:
      prompt: |
        Update the API documentation in README.md to reflect
        the changes made to the API endpoints in this PR.
      anthropic_api_key: ${{ secrets.ANTHROPIC_API_KEY }}
```